**Worked example: one user registers and logs in**

This example traces a user through the sample Python `AuthSystem` class in the appendix of Anthropic's guide "Scaling agentic coding across your organization". The credentials come from the guide's own test data: `user@example.com` with the password `SecurePass123!`.

**Registration.** `register` starts with input validation. The email has to match a regular expression, the password has to equal its confirmation, and the password has to be strong enough. The rule asks for at least 8 characters, including an uppercase letter, a lowercase letter, a digit and a special character from `@$!%*?&`, and `SecurePass123!` meets it. Next comes the duplicate check, which raises "Email already registered" if the address is taken. Only after both stages does the method hash the password with bcrypt and create the user:

```python
password_hash = bcrypt.hashpw(password.encode('utf-8'), bcrypt.gensalt()).decode('utf-8')
```

The password reset path hashes a new password in the same way.

**Login.** `login` fetches the user by email and compares the submitted password with the stored hash:

```python
bcrypt.checkpw(password.encode('utf-8'), password_hash.encode('utf-8'))
```

A mistyped password raises `AuthenticationError("Invalid credentials")`, and so does an email that was never registered.

**Result.** With correct credentials the caller receives the user's id and email plus two JSON Web Tokens, each built by `jwt.encode(payload, self.secret_key, algorithm='HS256')` from a payload of `user_id`, `type`, `exp` and `iat`. Under the default settings the token of type `access` lasts 1 hour and the token of type `refresh` lasts 30 days. A third type, `reset`, is issued only for password resets and expires after 1 hour.